Every new hire on Lucía's engineering team spends a morning assembling the same pieces for Claude: several service connections, written procedures, a few automated triggers, language tooling and a helper agent. She wants to hand people one thing to install.

Plugins for Claude are built for that kind of packaging. A plugin lets a developer bundle skills, Model Context Protocol (MCP) servers, hooks, LSP servers and specialized subagents into one easily consumable distribution method. The MCP servers give access to tools and data in external systems, and the skills teach how to use them for real work. Anthropic calls the plugin approach the best way to unify multiple context providers with minimal friction. For Lucía, that means collecting the separate pieces into a single plugin and distributing that.